**Q: In my head, Claude plus Amazon has always meant Bedrock. So for Claude Platform on AWS, I swap `anthropic-java` out for `anthropic-java-bedrock`, right?**

Both halves of that need adjusting. The artifact for Claude Platform on AWS is `anthropic-java-aws`; `anthropic-java-bedrock` is a separate cloud artifact of the Anthropic Java SDK. And nothing gets swapped out, because cloud artifacts are added beside the main `anthropic-java` dependency.

A Java project for Claude Platform on AWS therefore declares `anthropic-java` and `anthropic-java-aws`, both at the same version. If the first is at `3.24.0`, the second is at `3.24.0` too. A project that does call for `anthropic-java-bedrock` follows the identical pattern: keep `anthropic-java`, add the Bedrock artifact, match the versions.